User Profiles became generally available in version 1.43.0 of the Anthropic CLI (`ant`), released 2026-10-19. Two days later, version 2.1.0 (2026-10-21) added enforcement status, enforcement actions and a filter to user profiles. Version 2.4.0 (2026-10-26) then added the `user_profile_id` field to two other resources, External Keys and Workspaces.